# Troubleshooting: a Rust MCP server on stdio breaks after a debug line is added

**Symptom.** A Model Context Protocol (MCP) server written in Rust with the `rmcp` crate, the Rust SDK for MCP, stops working with its host, for example Claude for Desktop, after someone adds a line that prints progress.

**Applies to.** STDIO-based servers. In `rmcp`, these use `stdio`, imported from `rmcp::transport`, which is the standard input and output transport.

**Cause.** The macros `println!()` and `print!()` send their text to standard output (stdout). On a STDIO-based server, any write to stdout corrupts the JSON-RPC messages, and the server breaks. Neither macro may appear in such a server.

**Find it.** Search `src/main.rs` and any other server code for `println!` and `print!`. A search of this kind also matches `eprintln!`, which is safe and can stay.

**Quick fix.** Swap the macro for the one that targets standard error (stderr):

```rust
// Breaks a STDIO server: goes to stdout
println!("Processing request");

// Safe on a STDIO server: goes to stderr
eprintln!("Processing request");
```

The message is unchanged, and only its destination differs.

**Lasting fix.** Adopt a logging library that writes to stderr or to files. In Rust, `tracing` and `log` are examples. Adding the library is half of the job, because the logging framework also has to be configured so that it avoids stdout. A logger that still emits to standard output corrupts the JSON-RPC messages just as `println!()` does.